A response stream that may stay open for minutes is the requirement a host must meet to run the Chat SDK × Claude Managed Agents quickstart. Virtual machines and containers running `npm start` qualify, with one setting to change first. The server deliberately listens only on loopback by default, at `127.0.0.1`, so the deployment's bind address has to be supplied through `HOST`.